A typo in the deployment settings of a PHP auction site went unnoticed for a year: the variable that names a stored Claude credential profile points at one that does not exist. After an upgrade, the lot-description page throws as soon as it creates its client.

Version 1 of the Anthropic PHP SDK no longer skips a bad `ANTHROPIC_PROFILE`. When no credential is passed and neither `ANTHROPIC_API_KEY` nor `ANTHROPIC_AUTH_TOKEN` is set, a missing or invalid profile makes `new Client()` throw `Anthropic\Core\Exceptions\AnthropicException`.

The developer can correct the name or unset the variable. Once it is unset, the client tries the workload identity federation variables and then the active profile on disk. That profile is the one that the `active_config` file names, otherwise `default`. Earlier versions used no profile when that file was absent.